A CTO wants to buy an alerting tool this week and document expected agent behavior some other quarter. Is that order workable? Anthropic's Zero Trust for AI agents guide says anomaly detection depends directly on the behavioral baselines already established, a baseline being the picture of how an agent normally behaves. Without that clear picture there is no reference point for deciding what counts as abnormal, so the tool would have nothing to compare against. Quality matters too: according to the guide, the stronger the baselines, the more effectively detection can separate genuine threats from routine variation. At the Foundation tier, a baseline can begin as a manual definition of expected agent behavior patterns.